Sixty thousand requests per day, counted across Heavy and Resource-Intensive endpoints combined, is the shared daily limit for one account type on the main Zoom REST API. The same account type may make 20 Resource-Intensive calls a minute, 40 Heavy calls a second, 60 Medium calls a second and 80 Light calls a second. That account type is Business+, as recorded in the rate-limits reference of the Zoom Plugin in Anthropic's knowledge-work-plugins repository.